**Q: Am I right that posting someone's email address without asking breaks the rules of anthropics/claude-code-playground? What else does?**

Yes. The Code of Conduct of anthropics/claude-code-playground names publishing others' private information, such as a physical or email address, without their explicit permission as unacceptable behavior. It gives four other examples. One is sexualized language or imagery, and sexual attention or advances of any kind. Another is trolling, insulting or derogatory comments, and personal or political attacks. Harassment is listed too, whether public or private. The last example is broader: other conduct that could reasonably be considered inappropriate in a professional setting.